The group-member `DELETE` endpoint takes two path values, `rbac_group_id` and `user_id`, and takes that user out of that group in a Claude Enterprise organization. In an incident workflow it ends a responder's temporary membership in the incident-responders group, whose custom role granted broader access. Call it after the incident closes, in the same rollback that restores the member's spend limit through the Spend Limits API.

```
DELETE /v1/organizations/rbac_groups/{rbac_group_id}/members/{user_id}
```